A translation agency's workbench feeds Claude three texts: house rules that only the agency controls, a glossary the client uploads and expects Claude to follow, and a memory store that any freelancer can write to. Currently all three are pasted into one prompt.

In a Claude API request, trust decides where each text goes:

- The house rules can go in a `role: "system"` message, on a model that accepts system messages. They are loaded once, and each updated version is appended.
- The glossary can go in a user message, since the user expects Claude to follow it.
- The freelancer memory, which the user would not expect Claude to trust, travels only in a `tool_result` block, starting with its very first version.

Appending revised house rules also suits models with preserved thinking, where rewording an earlier system message invalidates the thinking after it.